**The follow-up request to Claude after an MCP tool call**

The follow-up request is the last request your server makes to Claude in a Model Context Protocol (MCP) flow such as looking up a user's GitHub repositories. Your server sends it after receiving the tool result from the MCP server through the MCP client. It carries the tool results as part of a user message, which gives Claude the information needed to formulate a complete response to the user's question.